**We route two MCP servers through one Claude Enterprise MCP tunnel (Docker Compose). How do I tell whose log line is whose, and where's the result?**

Two fields in each `request completed` line answer that. List the lines from `mcp-proxy`, the stack's proxy, within 2 minutes of the test tool call:

```bash
docker compose logs --since 2m mcp-proxy | grep "request completed"
```

`request_host` carries the connector's hostname. For a connector whose URL is `https://docs.abc123.tunnel.anthropic.com/mcp`, look for the line with `docs.abc123.tunnel.anthropic.com` in that field. On the same line, `status` shows what your MCP server responded. Each server has its own connector, so match on `request_host` first and read `status` second.